`case CitationCharLocation c:` and `case CitationPageLocation p:` are the branches of a `switch (citation.Value)` that cover plain text documents and PDFs in the Claude API C# SDK. The first reads `CitedText`, `StartCharIndex` and `EndCharIndex`. The second reads `CitedText`, `StartPageNumber` and `EndPageNumber`. Here `citation` is an entry of a response block's `TextBlock.Citations`.

```csharp
switch (citation.Value)
{
    case CitationCharLocation c:   // plain text documents
        Console.WriteLine($"{c.CitedText} (chars {c.StartCharIndex}-{c.EndCharIndex})");
        break;
    case CitationPageLocation p:   // PDFs
        Console.WriteLine($"{p.CitedText} (pages {p.StartPageNumber}-{p.EndPageNumber})");
        break;
}
```